Informatica is a plugin listed in the Claude marketplace on claude.com. Its listing describes it as "Governed catalog discovery for Informatica Intelligent Data Management Cloud," and attaches the label CDGC to that description. In practice, catalog discovery here means searching an enterprise data catalog for assets such as tables, files and glossary terms, and reviewing governance details such as ownership and certification before any data is queried.